**Code review: a cached Linked billing approval URL**

A Python back end using Claude Platform Linked billing (beta, Claude API) builds the approval link once at startup and serves it from its "Link your Claude organization" button. Here `response` is the result of a single startup POST to `https://auth.claude.com/v1/oauth/par`.

```python
from urllib.parse import urlencode

query = {"client_id": CLIENT_ID, "request_uri": response.json()["request_uri"]}
APPROVAL_URL = f"https://auth.claude.com/oauth/authorize?{urlencode(query)}"
```

**The URL shape is right.** The browser should go to `https://auth.claude.com/oauth/authorize` with `client_id` and `request_uri` as query parameters.

**The caching is wrong.** A `request_uri` is good for one use and expires after 10 minutes. Send a fresh pushed authorization request, the back-end call that returns the `request_uri`, on every click.

**Move the secrets into the click handler.** The first thing to do on a click is create a `state` value and a PKCE code verifier, a random secret proving that your back end began this approval:

```python
import base64
import hashlib
import secrets

state = secrets.token_urlsafe(32)
code_verifier = secrets.token_urlsafe(64)
code_challenge = base64.urlsafe_b64encode(
    hashlib.sha256(code_verifier.encode()).digest()
).rstrip(b"=").decode()
```

Send `code_challenge` with `code_challenge_method` set to `S256`. Keep `state` and `code_verifier` on the back end, tied to both the browser session and the customer's record.

**Check the button itself.** It belongs where customers manage billing or integrations, and its HTML, colors, and logo come ready to copy, so a custom design is unnecessary.